Only identifiers and an event type arrive with a session webhook from Claude Managed Agents; the session's current state has to be fetched afterward. The handler gets the kind of event (for example `session.status_idled`) in `type`, the session in `session_id`, the organization in `organization_id` and the workspace in `workspace_id`. A deprecated `id` field is also present and should be passed over in favor of `session_id`. All five fields are nested one level down in the JSON payload, in the object named `data`.